The manager of a customer support team notices that agents switch models for one difficult case and then stay on that choice for weeks, because Claude Desktop on 3P (third-party) keeps their last pick. A reminder taped to each monitor has not helped.

The managed-configuration key `alwaysStartWithDefaultModel` ("Always start with the default model") fits this problem. It is a boolean, available since version 2.110.0. When it is on, each new conversation or task starts on the default model and effort rather than on the user's last choice.

```json
{
  "inferenceModels": ["claude-sonnet-5", "claude-opus-4-8"],
  "alwaysStartWithDefaultModel": true
}
```

The default model is the first entry of `inferenceModels`, so these agents begin on `claude-sonnet-5`. The key is not a lock: users can still change both the model and the effort afterward. Turning a model off altogether is the job of a different key, `deniedModels`.